Pull request ability and repository contents are configured in different places in Claude Managed Agents (beta), and the order is fixed. The connection used for pull requests belongs to the agent, so you define it when you create the agent, by declaring the GitHub MCP server. The code itself belongs to the session, which you create next from that agent. There, the repository is mounted into the session sandbox by listing a `github_repository` entry in `resources`.